Retrieve a Telemetry Destination, the Claude API's beta endpoint `GET /v1/organizations/telemetry_destinations/{destination_id}`, has an example 200 response with eleven top-level fields. They are `id`, `created_at`, `updated_at`, `display_name`, `endpoint_url`, `header_names`, `delivery_health`, `state`, `traces`, `workspaces` and `type`. Among them, `header_names` is an array of strings, and `type` holds the value `"telemetry_destination"`.